**The Write tool's read-first rule in Claude Code 2.1.228**

The Write tool in Claude Code had its read-first rule relaxed in version 2.1.228, dated August 11, 2026. Newer models became able to overwrite an existing file that they hadn't read during the current session, which aligned Write with the rules of the Edit tool. Older models still had to read the file before overwriting it. The 2.1.228 release note grouped models only as newer or older, without listing versions.